**We run campaigns on a few platforms, and I'm trying to work out whether the Toffu plugin for Claude is only an ad-account connector. Does it reach anything besides the ad platforms?**

It reaches more than ad accounts. According to its Claude marketplace listing, Toffu connects Claude to four parts of a company's marketing stack: ad accounts, analytics, content channels and marketing memory. For the ad accounts, the listing names Google Ads, Meta Ads and LinkedIn Ads and adds "and others", so those three are not the complete set. Being connected is different from being able to make changes, though. All writes stay off until a workspace owner or admin turns on MCP write access in Toffu.